Replies that arrive while the model is still producing them require a streamed call. When a self-hosted Claude Managed Agents server runs with `inference.provider: gateway`, it makes streamed calls by default only if the gateway's request format is `anthropic-messages`. For the `vertex-raw-predict` and `bedrock-invoke` formats, streaming is off until you enable it. The switch is `inference.gateway.streaming`, or `CMA_INFERENCE__GATEWAY__STREAMING` as an environment variable.

```yaml
inference:
  gateway:
    format: bedrock-invoke
    streaming: true
```